**Can a stuck tunnel rollout wait until tomorrow?**

It shouldn't. During a Kubernetes rollout of a Claude Enterprise MCP tunnel, leftover old pods may go on serving, which can make the situation look stable. Their service ends when they restart. If the replacement pods don't reach Ready, the status for a pod connected to Anthropic, the rollout is stalled and its cause needs fixing right away.